**What the `AssumeConsole` permission unlocks on Claude Platform on AWS**

The IAM permission `aws-external-anthropic:AssumeConsole` lets a principal sign in to the Claude Console for Claude Platform on AWS, the Anthropic-operated Claude offering accessed through an AWS account. Console access there is federated through AWS IAM, so this permission is the entry requirement. Using it takes three steps:

1. Assume an IAM role that has the permission.
2. Open the Claude Platform on AWS page in the AWS Console.
3. Select **Admin** or **Developer**, then click **Sign in**.